# Questions from administrators of Claude Code server-managed settings

Server-managed settings are the organization settings that Claude Code fetches from the server. These answers cover reports that users bring to the person who maintains them.

**A user's warning says `no setting in the server response could be applied as written`. Whose problem is it?**
It is the administrator's. This cause in the "Remote managed settings failed to load" warning means that the server answered and none of the returned settings passed validation. Correct the settings on the server.

**Another user quotes `server returned invalid settings`. Is that different?**
No. That is how the same cause read before Claude Code v2.1.282.

**Someone cannot start a session and sees `none of the settings the server returned could be applied as written`.**
That wording appears when the organization's settings must load before a session starts. Fix the organization's server-managed settings first, then have the user retry.

**Why did a user on an old version see no warning when the fetch failed?**
Before v2.1.248, the debug log was the only place Claude Code reported a failed settings fetch.

**A user declined the security approval dialog. Are they locked out?**
They are not. When settings need approval and the user declines, Claude Code prints "Managed settings were not approved; exiting without applying them." and exits. The decline is not stored, so the dialog appears again at the next start, and approving it continues under the organization's settings. Users unsure about a listed setting should ask you before approving.